Two colleagues on a strategy team disagree about tooling. One runs fixed, repeatable queries every week and wants structure. The other wants more flexible access to the same provider's data. Their manager asks whether they have to settle on one approach.

They do not. S&P - Deterministic Retrieval, a plugin in the Claude marketplace, can be used alongside S&P Global - Adaptive Retrieval. Its listing says that the pairing is for teams that need both structured and flexible data access. The structured side is S&P - Deterministic Retrieval, which uses defined parameters and structured queries for LLMs and agent-based systems that know exactly what they need from S&P Global data. The team can keep it for the weekly queries and use S&P Global - Adaptive Retrieval next to it.